**`CLAUDE_CODE_DISABLE_MOUNTED_DRIVE_RM_PROMPT` in Claude Code**

`CLAUDE_CODE_DISABLE_MOUNTED_DRIVE_RM_PROMPT` is an environment variable that switches off Claude Code's mounted drive prompt. That prompt appears on macOS, Linux, and WSL when a recursive `rm` targets a mounted drive path such as `/mnt/c`, and its reason begins `Dangerous rm operation on mounted drive path`. Give the variable the value `1` in your shell, then launch Claude Code from the same shell:

```bash
export CLAUDE_CODE_DISABLE_MOUNTED_DRIVE_RM_PROMPT=1
claude
```

The variable removes only this one prompt. Certain `rm` commands on mounted drive paths can still ask for approval for other reasons.